**Tuning coordination through the project conversation**

The project conversation in a Claude Code project is also where you tune how Claude coordinates threads, the sessions it starts for each task. Tell it how many threads to run at once, when to post updates, and when to open pull requests. Examples:

- "Propose threads and wait for my go-ahead before starting them"
- "Reuse an existing thread for follow-ups in the same area"
- "Only post when something finishes or is blocked"
- "Don't open a pull request until I've seen the plan"

Claude keeps to these as instructions; they aren't enforced settings. Projects are in public beta on Pro, Max, Ultra, Team, and Enterprise plans.